A telecom administrator at a community college inherits two chores. The monthly phone report is still built on legacy Zoom Phone call logs, and every term he changes by hand how calls are handled for staff, automated greeting lines and queues.

Both chores match high-level scenarios in the `build-zoom-phone-integration` skill, which belongs to the partner-built Zoom plugin in Anthropic's knowledge-work-plugins repository. One scenario is call analytics migration from legacy call logs to call history/call elements. The other is admin automation of call-handling settings for users, auto-receptionists and call queues.

The skill's routing guardrail sends call records, analytics and automation to the Phone REST API and webhooks. Its quick links include `references/deprecations-and-migrations.md` and `references/call-handling-patterns.md`, and it points to `scenarios/high-level-scenarios.md` for scenario details.